**When the Claude desktop app can't contact its gateway at launch**

At startup, the Claude desktop app may fail to reach the base URL set for an LLM gateway, the proxy an organization runs in front of the model provider. It reports this as `Gateway was unreachable`. The two things to check are the URL and the network path, and a direct one-token curl call tests both. With `ANTHROPIC_BASE_URL` and `ANTHROPIC_AUTH_TOKEN` exported in the shell, run:

```bash
curl -sS -w '\n%{http_code}\n' -X POST "$ANTHROPIC_BASE_URL/v1/messages" \
  -H "Authorization: Bearer $ANTHROPIC_AUTH_TOKEN" \
  -H "anthropic-version: 2023-06-01" \
  -H "content-type: application/json" \
  -d '{"model": "claude-sonnet-4-6", "max_tokens": 1, "messages": [{"role": "user", "content": "."}]}'
```

For a gateway that expects `x-api-key`, replace the `Authorization` header with `x-api-key: $ANTHROPIC_API_KEY`.